Dispatchers at a tow-truck company type questions to an agent while a stranded driver waits on the phone. The agent runs Claude Opus 5.5 through Microsoft Foundry on self-hosted Claude Managed Agents (provider `foundry`), and the C# developer wants shorter waits.

Fast mode fits, and on Foundry it comes as its own model, priced above the standard rate. Setting it up takes three steps:

1. Deploy the `claude-opus-5-5-fast` model in Microsoft Foundry under exactly that name.
2. Add the ID to the server's settings file and apply the change:

```yaml
models:
  settings:
    claude-opus-5-5-fast: {}
```

3. Set each agent's model to `claude-opus-5-5-fast` and omit `speed`, which is `Speed` in C# and Go.

All requests to that model run in fast mode. Avoid putting `fast_supported` on the standard `claude-opus-5-5` model, since every turn would then fail for agents that request fast mode.